A researcher at a model-driven fund spends most of his day in code, testing trading ideas and checking whether published academic results hold up on the firm's own numbers. He asks where an AI system would fit. According to Anthropic's guide "The AI Investment Firm," quantitative and systematic firms should start with Claude Code inside the research codebase, in line with the guide's rule that the starting point follows where people spend their hours. Two processes are listed as distinctive for these firms. The first is agent fleets, groups of agents that propose, implement and score signals. The second is replicating papers on internal data. For this researcher, the guide's first step is bringing Claude Code into the repository where his research already lives.